**When, if ever, is a namespace-wide match acceptable in a Claude API federation rule for EKS? I keep hearing "never use wildcards".**

"Never" is slightly too strong; there is one condition under which it fits. In a Workload Identity Federation rule, ending `subject_prefix` with `*` makes it a prefix match. A value like `system:serviceaccount:inference:*` therefore accepts the `sub` claim of any Kubernetes service account in the `inference` namespace. Use it only if every service account in that namespace should map to the same Anthropic service account. If even one of them should not, stay with an exact subject such as `system:serviceaccount:inference:inference-worker`. The working principle is to be as specific as the workload allows.